**The deliverables after a machine goes down**

After a breakdown, a planner receives a drafted adjustment to the preventive maintenance (PM) plan, and the next production report receives a structured downtime record. Alongside these come candidate causes in ranked order with evidence and discriminating tests, the history cited for each one, and a plain account of what the sensor data showed. A figures block is mandatory, and the maintenance section of the Operations command-center page is placed as an artifact. Together these make up the output of breakdown-to-next-report, a skill in the Claude for Manufacturing plugin.